**After a custom tool call is refused, what goes on the wire? (Managed Agents, Rust)**

It depends on who refused, though the client never executes the tool either way. Take a reviewer who rejects a paused `delete_branch` custom tool call in a Claude Managed Agents (beta) session. The Rust client sends `user_tool_confirmation` with `BetaManagedAgentsUserToolConfirmationResult::Deny` and does not store the call among its approved calls. If the `AgentCustomToolUse` event had instead arrived with `evaluated_permission` of `Deny`, the client would send no event at all, since the server answers such a call.